Four kinds of product lead to four different lines of FDA research. Biologics are researched under the biologics license application (BLA) track and new chemical entities under the new drug application (NDA) track. An approved product changed in dose, route, indication or formulation belongs on the 505(b)(2) track, while a generic of an approved drug belongs on the abbreviated new drug application (ANDA) track. Claude follows this routing when it runs the pathway decision step of the clinical-trial-protocol skill, published in Anthropic's anthropics/healthcare GitHub repository.